# Worked example: a session that never gets its first message

An operator runs Claude Code v2.1.287 runners in a self-hosted environment (public beta, Team and Enterprise plans), with traffic to `api.anthropic.com` going through a proxy. A developer starts a session, a runner picks it up, and Claude doesn't reply.

**Gathering evidence.** The runner uses the default `--log-level info`, and its version is new enough; an older runner would log the relevant lines later or omit them. The operator waits out `--startup-timeout-min`, left at its 15-minute default, until the runner stops the session with a line containing `no child output for` and ending `— releasing`. Searching for `SDKStartup: SSE` locates lines after `finished: interrupted`. Because most lack a timestamp, the operator keeps in mind that a log collector may show them out of place. One contains:

```text
SSE connect failed (no response in 30s)
```

**Interpreting it.** That text, like `SSE liveness timeout`, calls for checking that the proxy forwards the request, passes response headers and data along as they come, and doesn't drop the connection.

**Stopping the loop.** The message is still pending, so a runner that can serve the session's owner picks the session up again and stalls identically. The operator archives the session in claude.ai/code.

**Fixing the proxy.** The operator changes handling for this request:

```text
GET https://api.anthropic.com/v1/code/sessions/<session-id>/worker/events/stream
```

Buffering is switched off for its `text/event-stream` response, the response may last up to an hour, and the idle timeout sits well above 15 seconds, since Anthropic's keep-alive arrives at least that often by default. A new session confirms that Claude answers.